A Canva autofill image field does not return an error when it receives an empty string, a file path, a URL, or a stale or invalid `asset_id`, according to the gotchas file of the social-content-engine skill in Anthropic's small-business plugin. Canva silently renders the template's default placeholder graphic instead, for example a generic landscape with clouds and hills. The design looks "finished", but the hero image is stock art and not the owner's product photo.